A QA engineer named Felipe has an agent that begins by reading test logs. If it finds a UI failure, he wants to give it control of a browser to reproduce the bug. He already adds ordinary tools mid-run and assumed that the browser could be attached the same way.

It can't. In the Anthropic TypeScript SDK, the tool runner methods `BetaToolRunner.addTools()` and `removeTools()`, which use the `inline-tools-2026-09-15` beta, don't work for runnable toolsets such as a browser or computer toolset.

Felipe has two options. He can build a new runner with `anthropic.beta.messages.toolRunner()` that includes the browser toolset in `tools`. Or he can change the toolsets with `setMessagesParams()` on a run created with `thread: false`, the setting that sends the whole history with every request. The second route changes `tools` mid-conversation, which misses the prompt cache.